A ticket-routing service for a help desk starts cleanly in its container. The first customer ticket then triggers a call to the Claude API, and that call fails with a file-not-found error. The developer assumed that a clean start proved the sign-in settings were right.

The service uses Workload Identity Federation, with `ANTHROPIC_IDENTITY_TOKEN_FILE` holding the path to the JWT issued by its identity provider. The Anthropic SDK opens that file lazily, at the moment it exchanges the JWT for an Anthropic token. A path that does not exist therefore surfaces on the first request.

Two things need confirming: that the projected-token volume is mounted, and that the variable matches the file's location. If the token is projected to `/var/run/secrets/anthropic.com/token`, the setting should read:

```bash
export ANTHROPIC_IDENTITY_TOKEN_FILE=/var/run/secrets/anthropic.com/token
```